**Q: Five vendor PDFs, one decision. What does Claude Cowork give me, and what if a vendor skipped something?**

In Anthropic's Claude Cowork product guide, a finance analyst with five analytics vendor proposals asks Claude Cowork to extract price, implementation timeline, what's included, what's extra, SLAs (service level agreements) and references from each PDF. She requests a comparison table as an .xlsx file and a short recommendation on which two vendors to shortlist and why. The output is a spreadsheet with one row per option and one column per criterion, plus a written rationale. If a proposal was silent on a criterion, the guide says Claude Cowork will note that rather than guessing.